**Q: First-time setup steps for linking a bank to Claude?**

On a Pro, Max, or Ultra plan in the US, where Personal Finance is in beta, open Claude on the web, Claude Desktop, or the mobile app, then:

1. Open "Personal Finance" in the side menu. Hover over More if it's not visible.
2. Select "Get started."
3. Choose your goals or skip them, then select "Continue."
4. Select "Link accounts with Plaid." Plaid is the network that connects apps to banks.
5. Review what Claude will access on "Connect Plaid to Claude," then select "Continue."
6. In Plaid, choose your bank, sign in, and pick the accounts to share.
7. Back in Claude, wait for the accounts to appear, then select "Link another account" or "Done."